**Q: Getting a 400 from `/v1/compliance/review/cases`. My client sends `anthropic-user-profile-id` on every call. Related?**

Very likely. On the Claude API's beta List Review Cases endpoint (`GET /v1/compliance/review/cases`), a request that carries the `anthropic-user-profile-id` header but has no `user_profile_id` query parameter is rejected with a 400 error. The header alone doesn't filter the list.

Fix it according to what you want. To list cases without a user profile filter, remove the header from this request. To list only cases containing a flagged message from one user profile, send that ID in the `user_profile_id` parameter:

```bash
curl -G https://api.anthropic.com/v1/compliance/review/cases \
    --data-urlencode "user_profile_id=$USER_PROFILE_ID" \
    -H 'anthropic-version: 2026-10-21' \
    -H "Authorization: Bearer $ANTHROPIC_API_KEY"
```